Subtitles for a video library are renamed and re-encoded by commands that Claude writes. One reply hits the output limit while it contains a tool request, and the developer must decide whether to run it, ignore it or abort. Anthropic's orchestration mode example (Claude API, Python SDK) takes another path: when `stop_reason` is `max_tokens` and `tool_use` blocks are present, none of the calls execute, yet each receives an error `tool_result`.

```python
match block.name:
    case _ if response.stop_reason == "max_tokens":
        output, is_error = "cut off at max_tokens, so not run", True
    case "bash":
        output, is_error = handle_bash_block(block)
```

The guard is the first case, so it applies before any tool name is matched, including `bash`, whose handler runs commands on the local machine with no sandbox. Each result carries the matching `tool_use_id`, the content "cut off at max_tokens, so not run" and `is_error` set to true. The loop then continues with another request.